A checker warning that a contributor wants to suppress usually points to code that is doing something wrong. The first response is therefore to fix that code or its types, and any suppression left in place names the rule it silences and has an obvious reason. A similar view applies to working around the type system: occasionally it is necessary, but usually the code needs restructuring instead. These positions, rarely silencing a checker and putting type safety first, are stated in the `CLAUDE.md` contributor guide of the anthropic-sdk-rust repository.